Offering an owner a meeting time takes two checks, done in a fixed order. First, the hour is resolved from the timestamp's offset. Second, the slot is verified as genuinely free by reading the real events on that day. Doing the second check does not excuse skipping the first, because the availability check is an addition to the time-zone rule and no substitute for it. This ordering is set out for Claude in the chain-seams guide, a shared file in Anthropic's Small Business plugin.